**Two conditions before any tool call is processed**

A response moves on to tool handling in Anthropic's orchestration mode example (Claude API, Python SDK, model `claude-opus-5-6`) when both of these hold: it stopped with `tool_use` or `max_tokens`, and it includes a `tool_use` block. Failing either one ends the user turn, with the `text` blocks joined and returned. Paused responses never reach that decision. The loop stores the assistant content, sees `pause_turn`, and sends the request again, using up one of at most `MAX_MAIN_TURNS` passes. The presence of a tool call is captured in a variable named `calls`:

```python
calls = any(block.type == "tool_use" for block in response.content)
```